**I keep seeing "6 hours" and "12 hours" for Claude Platform on AWS. Which is the real limit?**

Both are real, and they measure different things.

Twelve hours is the ceiling on a short-term API key, the credential you can pass as `api_key` when SigV4 request signing isn't practical. A key may expire sooner: its lifetime is the lesser of the duration you requested, the expiry of the underlying credential, and 12 hours.

Six hours belongs to Managed Agents. A session can run autonomously, meaning with no user events, for at most 6 hours before it needs reauthentication. Sending any user-role event lets it continue.

So the 12-hour figure describes how long a key is valid, and the 6-hour figure describes how long a session goes unattended.